**Keeping both devices in one organization**

Copied Claude Desktop on third-party (3P) data has to land on a device in the same organization, and how that is achieved depends on where the configuration comes from. With the Enterprise Admin Console, nothing is deployed; when the app asks for a Claude sign-in, the user picks the same account and organization as before. With MDM, which includes a profile that merely points to a bootstrap server, the administrator deploys the managed configuration ahead of the app's launch. The two devices then either share one `deploymentOrganizationUuid` value or both leave it unset.